**Q: Each improvement suggestion from skill-creator's Post-hoc Analyzer says what effect the change should have, right? What does one look like?**

Yes, the `expected_impact` field carries that. The Post-hoc Analyzer, the agent in Anthropic's skill-creator plugin (`anthropics/claude-plugins-official`) that proposes fixes for the skill that lost a blind comparison, writes JSON containing an `improvement_suggestions` array. Every entry has four fields: `priority`, `category`, `suggestion` and `expected_impact`.

The sample entries in the agent's template use priorities such as "high" and "medium", and categories such as "instructions", "tools" and "error_handling". One of them reads:

```json
{
  "priority": "high",
  "category": "tools",
  "suggestion": "Add validate_output.py script similar to winner skill's validation approach",
  "expected_impact": "Would catch formatting errors before final output"
}
```